**Failed attempts and retries in organization webhooks**

A failed attempt, in organization webhooks (Claude API, beta), is a delivery to which your endpoint gives a response outside the `2xx` range, or no response within 5 seconds. Anthropic follows a failure with a few retries, spread over the next few minutes. When none of the attempts succeeds, Anthropic drops the event. The retry period is short enough that even a brief outage of your endpoint can lose events.